An operations dashboard at a contract-summarizing service shows one gauge labeled "reserved tokens left," made by adding everything sent to everything generated. The gauge looks healthy, yet some calls are not getting prioritized treatment. A single total hides how the Claude API's Priority Tier is committed: as two distinct amounts, a number of input tokens per minute and a number of output tokens per minute. The dashboard needs a gauge for each. When a request uses `service_tier="auto"` with a model that has a commitment, the response headers report them separately:

```text
anthropic-priority-input-tokens-limit: 10000
anthropic-priority-input-tokens-remaining: 9618
anthropic-priority-output-tokens-limit: 10000
anthropic-priority-output-tokens-remaining: 6000
```

Long contracts draw mainly on the input amount, and long summaries on the output amount. Requests beyond the committed capacity fall back to standard tier. This applies to existing commitments only, since service tiers are legacy and Priority Tier is no longer sold.